A `400` response comes back from the Claude Tag API (beta, Claude Enterprise only) when a request clears either of two stored values by setting it to `null`. One is the reply mode, which sets how Claude takes part in a Slack channel. The other is an environment that's a restricted runner pool, which only some members may use and which an organization owner chooses in claude.ai.